The person who used to receive urgent AI questions at a publishing house has moved to another department, and the deputy general counsel needs the new name on file. He went through a full setup interview when he first configured his legal tooling in Claude, and he does not want to repeat it for a single edit.

AI Governance Legal, a plugin in the Claude marketplace, has a skill for this called `customize`. It offers guided customization of the AI governance practice profile, so he can change one thing without re-running the whole cold-start interview, the interview in which the plugin learns a user's practice.

The items it can adjust include risk posture, escalation contacts and use-case registry entries. He runs `customize`, updates the escalation contact, and skips the rest of the interview.